A PostgreSQL service file is one of the places where a self-hosted Claude Managed Agents server accepts the name of its database host. The other two places are the connection string itself and the `PGHOST` variable. After an upgrade, the server starts only if every database connection string gets a host from one of these three sources. The rule holds whichever release you upgrade from, so check each connection string in your database settings as part of the upgrade preparation.